A survey-research firm's analysis agent draws on know-how from several places: the team's own folder, a skill another department uploaded, a vendor's GitHub repository, and spreadsheet handling. The developer is about to copy everything into one directory.

Copying isn't required, because `ant apply`, the `ant` CLI command that manages Claude API resources from files, accepts several forms in an agent's `skills` list. A relative path or glob points at skill directories in the project. A `skill_...` ID points at a skill these files don't manage. A URL of the form `https://github.com/<owner>/<repo>/tree/<branch>/<dir>` names a directory that the command downloads and uploads. Any other value goes to the API as written.

```yaml
skills:
  - ../skills/weighting
  - https://github.com/<owner>/<repo>/tree/<branch>/<dir>
  - {type: anthropic, skill_id: xlsx}
```

The other department's skill joins the same list as its `skill_...` ID. A private GitHub repository needs `GITHUB_TOKEN` set.